### How do I know the Helm shutdown worked?

*Should the namespace be completely empty after I stop a compromised, archived Claude Enterprise MCP tunnel on Helm?*

Not always. The last of the stop commands lists what is left:

```bash
kubectl -n mcp-tunnel get pods
```

Two kinds of pod are allowed in that output. The `mcp-tunnel-setup` pods of a failed setup Job can stay until you delete the stored credentials. With Argo CD, finished pods of the `mcp-tunnel-cert-renew` CronJob can stay too.

Any other tunnel pod, a gateway pod for example, means the shutdown isn't complete, so run the stop commands again. Substitute your own install name for `mcp-tunnel` if it differs.